`content_block_stop` fires in a Claude Messages API stream when a content block finishes, and it means that this block is complete. Its counterpart, `content_block_start`, fires when a new block begins, whether that block is text or tool_use (a call Claude makes to a tool). In the TypeScript SDK, the start event exposes the kind of block as `event.content_block.type`. Neither event says that the whole message is over, which is the job of `message_stop`.